# How to link trials, papers, company materials and patents in asset-comps work

Anthropic's anthropics/life-sciences repository includes a style guide for asset-comps analyses at `asset-comps/references/04-writing-style.md`. These steps follow its instructions to Claude for choosing URLs.

**Step 1: Name the trial with its registry number.** Make the NCT number, the trial's identifier on ClinicalTrials.gov, a clickable link, and add the trial name or acronym if one is available:

```markdown
Phase 3 [[TRIAL] trial (<NCT ID>)](https://clinicaltrials.gov/study/<NCT ID>)
```

The link goes directly to the study page. The guide marks the bare homepage, `https://clinicaltrials.gov`, as a bad link.

**Step 2: Choose the link for the results.** Link to the publication if the results are published, to ClinicalTrials.gov if results are posted there, and to a company press release if that is the only source.

**Step 3: Use the PubMed ID format for papers.** Write `https://pubmed.ncbi.nlm.nih.gov/<PMID>/`, and avoid DOI redirects when a PubMed ID is available:

```markdown
[[TRIAL] trial](https://pubmed.ncbi.nlm.nih.gov/<PMID>/) showed an X% responder rate vs Y% on placebo
```

**Step 4: Point to a specific company document.** A press release or presentation such as `https://www.company.example/news/company-announces-phase-3-results` is good. `https://www.company.example` is bad because it requires navigation.

**Step 5: Send patents to Google Patents.** The guide chooses Google Patents for accessibility, in the form `https://patents.google.com/patent/<publication number>`. A USPTO link is the alternative if the official text is needed.